The display-only chart template of the `build-mcp-app` skill (mcp-server-dev plugin, anthropics/claude-plugins-official) sends its summary and its data in one text content block. The tool writes a human-readable summary line, a blank line (`\n\n`) and then `JSON.stringify(data.points)`. In the widget, the `app.ontoolresult` handler receives the tool result, skips past the blank line, parses the remainder and draws on a `<canvas>`:

```js
app.ontoolresult = ({ content }) => {
  const text = content[0].text;
  const jsonStart = text.indexOf("\n\n") + 2;
  const points = JSON.parse(text.slice(jsonStart));
  drawChart(document.getElementById("chart"), points);
};
```